The `output-300k-2026-03-24` header unlocks longer responses from Claude Sonnet 4.6, up to 300K output tokens. It is a beta feature and it applies to the Message Batches API. Calls made synchronously through the Messages API stay under the model's standard 128K max output. Getting beyond 128K therefore takes two things together: submitting the work as a batch and including this beta header.